A backend engineer at a publishing house asks Claude to spread a manuscript check over many agents. She cannot tell from the final answer whether that happened or whether one agent worked through the chapters alone.

The stream of the Python Agent SDK shows it. A Claude Code dynamic workflow starts when Claude calls the Workflow tool with a JavaScript orchestration script. That call appears as a `ToolUseBlock` named `"Workflow"` inside an `AssistantMessage`, and the script is in the block's input:

```python
async for msg in query(prompt=prompt, options=options):
    if isinstance(msg, AssistantMessage):
        for block in msg.content:
            if isinstance(block, ToolUseBlock) and block.name == "Workflow":
                script = block.input.get("script", "")
                print(f"{len(script.splitlines())}-line orchestration script")
```

To trigger the call, she includes `"Workflow"` in `allowed_tools` and writes "use a workflow to…" in the prompt. This needs Claude Code v2.1.154 or later, compatible with the CLI bundled from `claude-agent-sdk` 0.2.90.